**Controlling the log level on outgoing requests in the MCP Inspector**

On a modern-era connection, the MCP Inspector web client stamps a default log level on every request it sends to the server. To change that level, or to opt out by choosing `off`, open the server's Server Settings and use **Log Level per Request**. The era itself is chosen in that dialog too: `legacy`, `auto` and `modern` are the values offered by the **Protocol Era** setting.